# How to restore a plugin that a content scan withheld (Plugins API)

These steps apply when members have lost a plugin because of its content scan, the check whose result the Claude Platform Plugins API reports in a version's `content_scan` object. They are for an organization-owned plugin in a `manual` marketplace.

1. **Confirm the block.** Read the version's scan. A result other than `pass` or `warn` withholds the version. If you read it again and see something different, follow the newer result.

2. **Decide whether to roll back.** The served version is the one members receive, and you can make an earlier version the served one while you work on a fix. The cost is that this pins the plugin permanently: your fixed version will be served only when someone chooses it.

3. **Roll back.** Pick an earlier version whose scan does not withhold the plugin, and set `served_version_id` to it. Members get the plugin back.

4. **Fix the cause.** For a scan that is `completed` with `fail`, look at `reason`, which gives the main concern. Edit the files to address it and store a new version. For this kind of plugin, storing a version means uploading it. If you would rather accept the concern than change the files, allow the failed scan in claude.ai.

5. **Check the fix.** Read the new version's scan until it shows `pass` or `warn`.

6. **Serve the fix.** Set `served_version_id` to the fixed version. Uploading alone does not finish the job, because the plugin has been pinned since step 3, and members stay on the earlier version until this step is done.